Before copying session files out of self-hosted Claude Managed Agents on Docker Compose, you need to find the volume behind each session's `/workspace`. Run `docker volume ls --filter label=cma-server.workspace=true` to see the sessions' volumes, and use `docker volume inspect <name>` when you want a volume's creation time. The project and the session ID, both of which the copy command needs, can be read from the volume's name, which has the form `<project>-ws-<session-id>`.